Marcus runs integrations for a company that releases software only twice a year. He needs any add-on to the Model Context Protocol (MCP) that he adopts to hold still between his releases, rather than shifting underneath him.

He should look for MCP extensions at the Stable stage. Of the three lifecycle stages, Experimental, Beta and Stable, this is the one where protocol changes come only with a new core protocol revision. Implementers can expect the extension's behavior to be fixed within a protocol revision. An extension enters Stable through a second Extensions Track SEP, a formal proposal, the first one being what admits it to Beta. Stable does not mean permanent: the extension can still change when a new core protocol revision arrives, so that is when Marcus should re-check it.